**Replacing hand-written labels on document pieces**

Hannah, a technical writer who also looks after her team's internal documentation search, has been typing a one-line note above every piece of text before it goes into the search database: which manual it belongs to, what it relates to. With hundreds of pieces, she can't keep up.

Contextual retrieval hands that job to Claude. It is a preprocessing step for a RAG (retrieval-augmented generation) pipeline, and it runs before the chunks, the pieces of a split document, are inserted into the retriever database. The steps are:

1. Take one chunk and the original source document.
2. Send both to Claude with a prompt that asks it to add context.
3. Receive a short snippet that "situates" the chunk within the larger document.

Hannah repeats this for every individual chunk, then combines each snippet with its chunk before insertion.